A municipal transit agency runs its rider-help assistant on Microsoft Foundry. The developer has several Claude deployments to choose from, some with model IDs containing `-fast`, and must pick one to catch questions that the main deployment declines.

On Microsoft Foundry, fast mode has its own model IDs, so the deployment chosen as a fallback matters. A fallback is the model that receives a request after a refusal. For each one, name a deployment that meets both conditions:

- It is a deployment of a different model from the one that refused.
- Its model ID has no `-fast`.

Pointing at the non-fast deployment of the same model misses the first condition, and another model's `-fast` deployment misses the second. This rule covers client-side fallback, where SDK middleware performs the retry, and any retry that the agency writes in its own code.